A quoting tool for moving companies already gets answers from Claude Platform on AWS. Now the developer is adding a background job that registers each mover as a customer, and it runs under a new AWS role. The job's first draft was copied from a project built on the Claude API.

What the job creates are user profiles, records whose IDs attribute requests to end customers. On Claude Platform on AWS they are created in the company's organization on that platform, so the job must use that platform's base URL and authentication in place of the copied ones. The calling principal, here the new role, needs the user profile IAM actions. Nothing has to be linked first when this organization creates the profiles. Quote requests then carry the mover's ID in the `anthropic-user-profile-id` header. The enforcement fields on these profiles don't always report restrictions and bans.